Running a two-lawyer office, an attorney has nobody above him, and setup forms that ask for his approver leave him with nothing to enter. The Regulatory Counsel plugin in Anthropic's claude-for-legal repository handles this in its setup skill, `/regulatory-legal:cold-start-interview`.

When he picks the practice setting "Solo / small firm (no hierarchy)," the skill tells Claude to skip the escalation-chain questions and reframe them. Instead of "who approves a material gap response," the question becomes "when do you pull in outside counsel or a colleague for a second opinion."

His answer still goes into the practice profile, the configuration the interview writes, but its meaning changes: the escalation field maps to *consult*, not *route for approval*. The profile therefore records when he seeks another view rather than a superior who must sign off.